An AI governance analyst is writing setup instructions that tell users what to type next. The full command feels clumsy in a sentence, so he shortens it to one word.

That shortcut breaks the instructions. The `CLAUDE.md` of `anthropics/claude-for-legal` requires canonical skill names in prose: when a `SKILL.md` tells the user to run `/foo`, `foo` must be the actual `skills/<foo>/` directory name. The rule matters especially for the `customize` and `cold-start-interview` skills.

Its example is `/triage` written for `/use-case-triage`. The short form looks right on the page, but it is a dead command, and nothing happens when the user types it. He should write `/use-case-triage` in full.

Two other kinds of reference are fine: Claude Code built-ins such as `/mcp` and `/plugin`, and skills of other plugins written as `/<other-plugin>:<skill>`.